A copywriter at a beverage brand says he could edit the packaging project last week and can now only leave comments. The help desk technician wants to see what changed before pinging the project owner.

The Compliance API feed shows it. The `design_project_member_role_updated` activity (object `DesignProjectMemberRoleUpdated`), returned by `GET /v1/compliance/activities`, records that a Claude Design project member's role was changed. The `role` field holds the role after the change: "viewer", "commenter", or "editor". The optional `previous_role` holds the role before it.

For the copywriter's case, an excerpt would read:

```json
{
  "type": "design_project_member_role_updated",
  "design_project_id": "design_proj_01HX...",
  "previous_role": "editor",
  "role": "commenter"
}
```

Since `previous_role` may be null or absent, any tooling the technician writes should not depend on it being filled in.